Choosing between `"full"` and `"excluded"` for web tool results is possible only on the web search and web fetch versions dated 20260318 in the beta Messages API of Claude Platform. A definition with an older web search or web fetch `type` offers no such choice. On `web_search_20260318` and `web_fetch_20260318`, the value goes in the optional field `response_inclusion`.

```json
{
  "type": "web_search_20260318",
  "name": "web_search",
  "response_inclusion": "full"
}
```